The `lessons.md` template in Anthropic's On-Call Kit includes an example incident entry titled "Example: retired skip rules resurrected by read-mode flag", tagged `#test-failures`. In the example, tests that should have run were silently skipped after a loader's read-mode flag flipped, so the executed-test count dropped while the CI pipeline stayed green. The entry's lesson is that "a *green* pipeline with a shrinking executed-test set is a coverage incident, not a quiet day."